The Bubble AI Agent takes the form of a chat window inside the editor of Bubble, the no-code app platform. Users type a question about how Bubble works or a request to add a feature. On the backend, Bubble enriches each message with context about the user's app: its elements, data schemas and logic. Claude also receives extensive instructions about Bubble's visual development language and a set of Bubble-specific tools for modifying apps.